`event.is_a?(Anthropic::Streaming::InputJsonEvent)` is the test that picks tool input fragments out of a Claude API stream in the Anthropic Ruby SDK. It is needed because `stream.each`, on a new stream created with `tools:`, yields the raw events and the helper events together. Each matching event has a fragment of the tool call's arguments in `event.partial_json`, ready to print. Below, `tools` holds tool definitions set up earlier.

```ruby
stream = client.messages.stream(
  model: :"claude-opus-5-6",
  max_tokens: 64000,
  tools: tools,
  messages: [{ role: "user", content: "Look up order 1042" }]
)

stream.each do |event|
  print(event.partial_json) if event.is_a?(Anthropic::Streaming::InputJsonEvent)
end
```